A startup's only infrastructure person, Grace, has cancelled a monitoring subscription and wants Claude to stop sending tracing data there. She calls Anthropic directly with an API key and would rather run one terminal command than write a program.

The Claude API's Delete a Telemetry Destination endpoint handles it with curl. A telemetry destination is a place the API sends spans to, identified by an ID of the form `tdst_...`. With that ID in `DESTINATION_ID` and her key in `ANTHROPIC_API_KEY`, she runs:

```bash
curl https://api.anthropic.com/v1/organizations/telemetry_destinations/$DESTINATION_ID \
    -X DELETE \
    -H 'anthropic-version: 2026-10-21' \
    -H "Authorization: Bearer $ANTHROPIC_API_KEY"
```

The API key travels as a Bearer token in the `Authorization` header. The call deletes the destination and its workspace list, the API stops sending spans to it, and it can't be restored.